**I've been poking around the private-equity plugin in anthropics/financial-services, and I assumed `dd-checklist` just prints one generic list no matter what kind of business you're looking at. Have I got that right?**

No, the command asks for more than a generic list. In the private-equity plugin of Anthropic's Claude for Financial Services repository, the `dd-checklist` slash command tells Claude to load a skill of the same name and then build a due diligence checklist that is comprehensive, tailored to the sector, and equipped with status tracking. The instruction in the command file is:

```
Load the `dd-checklist` skill and generate a comprehensive, sector-tailored due diligence checklist with status tracking.
```

As with other output from the repository, the README says that you are responsible for verifying what it produces.